For Claude to use someone's vocabulary, follow their steps, and deliver the outputs they expect, it needs to know their recurring processes. In Claude Cowork, the person captures such a process by building a skill. Skills can then be bundled into a plugin, and Cowork also lets the person install plugins or customize them.